**Q: Is the `/mcp` panel the only way to do OAuth for an MCP server? I'd rather not start a whole Claude Code session just to log in.**

There is a shell command for it. `claude mcp login <name>` runs the OAuth flow of a configured Model Context Protocol (MCP) server directly from your shell, so you don't need to open the `/mcp` panel inside a Claude Code session. For a server you added as `sentry`:

```bash
claude mcp login sentry
```

To clear the stored credentials later, run `claude mcp logout <name>`, which in this case is `claude mcp logout sentry`. A claude.ai connector has its own separate procedure for authorizing again from the shell.